**Detecting a failed summary: is catching HTTP errors sufficient?**

*Ops here. I want an alert when on-demand compaction produces nothing.*

Status codes will miss it. When on-demand compaction on the Claude API (beta `compact-2026-09-04`) cannot write a summary, the response is a 200 with empty `content` and no `compaction` block. Alert on the missing block and log `stop_reason`, which is then the summarization call's own:

| `stop_reason` | What it reports |
|---|---|
| `max_tokens` | The summary was cut off |
| `model_context_window_exceeded` | No room for the summarization prompt |
| `refusal` | The call ended in a refusal |
| `tool_use` | The call ended in tool use |
| `end_turn` | No text was produced |

A successful call instead returns one signed `compaction` block with `stop_reason: "compaction"`.